**Exceeding Zoom's per-second rate limit**

Exponential backoff, where each retry waits exponentially longer than the last, is the remedy for sending the Zoom REST API too many requests in a second. The sign of the problem is the message "You have reached the maximum per-second rate limit for this API." together with Zoom error code 200. The common-errors reference of the Zoom plugin in Anthropic's knowledge-work-plugins repository files this response under HTTP 429 Too Many Requests.